Should a week of prompt tuning be thrown away because the scoring rubric was wrong? The developer of a Claude-powered auction-catalog writer has just corrected the rubric and re-graded all variants from their stored outputs, and he has old and new grades side by side.

The `/claude-api hillclimb` workflow, the loop for improving an app against a fixed eval, settles this with two checks. First, the variant that was best before the fix must still be best. Second, its lead over baseline, the starting version, must have held. When both are true, the loop continues from where it was. When the ranking flipped, or the lead collapsed to noise, the prior rounds were tuned to the wrong signal. The next step then is to lay out a before/after table of the grades and propose restarting from baseline. The comparison has to happen before the old grades are overwritten.